A verified organization planning how long it can depend on a model can count on at least a year from launch in this case: the release took place on June 9, 2026, and retirement is promised not sooner than June 9, 2027. The status shown for the model is Active, with the qualifier that verification is required. These lifecycle details belong to Claude Mythos 5 (`claude-mythos-5` on the Claude API).